Priya coordinates training sessions for a bakery chain. She wants a small internal page that shows the next sessions, their invitation text, who has signed up and which polls are prepared, without changing any of it.

Read access is enough for this. In the classic OAuth scopes reference that ships with the Zoom plugin for Claude, which draws on Zoom's developer documentation, the permissions `meeting:read` and `meeting:read:admin` are associated with List upcoming meetings, List meetings, Get a meeting and Get meeting invitation. They also cover List meeting registrants, Get a meeting registrant, List registration questions, List meeting polls and Get a meeting poll. The same two scopes list List meeting templates, Get meeting's token, Get livestream details and Get a meeting survey. If Priya hosts the sessions herself, `meeting:read` ("View your meetings") fits; `meeting:read:admin` is described as "View all user meetings".